**Q: Should I subtract my slow database tool from TTLT? That time isn't Claude's fault.**

Leave it in. Time to last token (TTLT) measures how long it takes until the full task is finished, and that span includes every model call and every tool run. Suppose your Claude agent makes a model call, runs the database tool, and makes a second model call to write the answer. TTLT starts at the beginning of the task, covers the first call, the query and the second call, and ends when the task is done. With the tool time removed, the number would no longer be TTLT, and it would understate the wait of a user who wants the finished result.